**Decision guide: which bootstrap restrictions to repeat in the device's own configuration**

Claude Desktop can get its settings from a bootstrap server, an organization-hosted HTTPS endpoint that returns per-user JSON. Between launch and the moment it applies a fresh response, the app uses a small record saved from the previous response. A sign-out erases that record, so a recorded setting that must hold before any response arrives belongs in the device's own configuration as well. The cases below show what the record does by itself.

**Blocked built-in tools.** The record can keep the tools and rules that `disabledBuiltinTools` blocks. The app uses this saved list only when the device's configuration doesn't set that key.

**Egress limits.** For `allowedEgressHosts`, the record stores a mark that hosts are limited. With the mark present, previews in Code sessions treat the list as empty until a response is applied. Set `allowedEgressHosts` on the device to avoid that empty-list treatment.

**Web Fetch through your own MCP server.** A mark records that the organization's own MCP server handles Web Fetch. Web Fetch is then off until the app applies a response, unless the device's configuration sets `managedMcpServers`.

**Claude's virtual machine.** In Claude Desktop 19.28495.1 or later, a response that leaves the virtual machine unused, as `desktopHome` set to `off` does, leaves a mark. At the following launch, the app doesn't download or start the virtual machine before it applies a response from the server.

**Other entries.** The record can also hold `skipWebFetchPreflight` set to `true` and some restrictions from a response that is still waiting for a restart.